**Which model does the QuickDesign plugin reach for when I just want an image edited?**

Nano Banana 2. The `quickdesign` plugin in the GitHub repository anthropics/claude-plugins-community has a skill for driving QuickDesign's AI image and video generation, and its model page `nano-banana-2.md` makes this model the default for image edits, compositions built from several product references, angle changes and state changes. The page gives the slug `nano-banana-2`, identifies the model as Gemini 2.5 Flash Image, and lists category `image_edit`, provider fal or kie, and status primary. It calls the model cheap, at about 12 credits per 2K edit, and fast. It also names it the canonical pre-stage for any UGC (user-generated-content style) video that needs a custom first-frame composition.